**Q: I've reached the "Create in AWS" step while connecting a customer's bucket, and I'm about to run it in our company's AWS account. Right move?**

Stop there, because that step is for your customer. When you connect a customer's own bucket for Enterprise Frontier Safeguards (EFS) through **Connect storage** in the Claude Console, the customer creates the bucket, so you give them what the step shows and they run the setup.

The step is named **Create in AWS** for an Amazon S3 bucket and **Create in Google Cloud** for a Google Cloud Storage bucket. After the customer confirms that they ran it, you return to the Console and click **Test setup**. For Google Cloud Storage, wait 10 minutes first so the grants take effect.